**Microsoft 365 sign-in with the Windows account in Claude Desktop**

Administrators can turn Microsoft 365 sign-in with the Windows account on or off in Claude Desktop through a managed setting that v2.26454.0 (2026-10-06) added. Its two values are `enabled` and `disabled`. A local configuration file or bootstrap remote configuration that turns it on looks like this:

```json
{
  "authentication": {
    "microsoftAuthDefaultAccount": "enabled"
  }
}
```

For plist or registry deployment through MDM, the key has the same name as the JSON field, `microsoftAuthDefaultAccount`.